A freelance marketer named Tomás handles the whole life of a client's campaign: finding search terms, building the ads, reading the results and shifting the money. He wants to know whether one add-on for Claude can help at every stage or only at one of them.

The Adspirer Ads Agent plugin in the Claude marketplace provides 91 tools. They span four kinds of work: keyword research, campaign creation, performance analysis and budget optimization. Those four areas match the stages Tomás goes through for each client. All 91 tools are accessible conversationally, which means he reaches them by stating what he needs in natural language. The plugin applies to campaigns on Google Ads, Meta Ads, TikTok Ads and LinkedIn Ads.